**Full rebuild triggers on every Claude model**

A full rebuild, meaning the loss of the tools, system and messages prompt caches together, is forced on every Claude model by just two kinds of change. One is switching the model. The other is adding, removing or reordering the tool definitions in the top-level `tools` of a Claude API request. A `thinking` or `effort` change can also clear all three tiers, but only on models that render the thinking configuration ahead of tools and system.